**Q: We run our own OpenTelemetry collector for Claude for M365 with traces turned off. So we never get the script and failed-tool fields, right?**

That depends on how the collector is set. These fields say whether an Office.js script in the Excel add-in's chat contains `.charts` and, for a failed tool call, give the Office API's error code and whether a chart object raised the error. They go wherever the add-in sends its other diagnostic traces.

A collector named in an administrator-managed settings document, such as the one the Enterprise Admin Console delivers, also gets them on log records, even with traces off. The fields are listed in the `agent.tool_execution` table on the "Configure a custom OpenTelemetry collector" page.